**Q: I spend half my day flipping between Ontra and Claude, copying things over. Is there a way to get at Ontra from inside Claude itself?**

Yes. Ontra appears in the Claude marketplace as a plugin, under the tagline "Query your Ontra data directly from any AI tool". What makes this work is the Ontra MCP Server, the connection through which an AI tool reaches Ontra data. With it, you put your questions about Ontra data straight to Claude, and you no longer need to move back and forth between applications to get the answers. Claude is not the only option either: Ontra's listing says that the server works from Claude and from other AI tools. The marketplace page carries an "Add to Claude" link.